Filling in a shortlist for a school-bus routing product's coding agent, a developer wants one figure per model that accounts for unsolved work as well as spend. Cost per solved task is that figure, and Anthropic advises comparing models on completed tasks, not per token.

For Claude Fable 5.1 at its default effort (the setting that trades cost for intelligence), Anthropic recorded 92.3% solved at $1.19 USD per solved task. The count covers 478 problems of its SWE-bench Pro subset and comes from a single run on August 26, 2026. The neighboring entries rest on more data: Claude Opus 5.5 at `low`, `medium` and `high`, and Claude Sonnet 5.5 at `medium` and `high`, each pool two runs.

The shortlist should carry a column for run count, and the finalists should be tried on the routing product's own tasks.